"Will these frozen accounts clear up overnight?" asks the owner of a fitness-plan coaching app. Its gyms are billed with Linked billing (Claude Platform OAuth, beta), using Anthropic's Python refresh sample, which marks a gym's stored tokens `on_hold` just before sending the refresh token. The sample removes that mark in exactly three cases:

1. The first request failed to connect, so the token never left the process.
2. The first request got a refusal that keeps the refresh token, such as a `429`.
3. The refresh succeeded and a new `ConnectionTokens` record was saved. Its fields default to `on_hold: bool = False` and `hold_reason: str | None = None`.

The mark stays after a lost refresh that couldn't be recovered, after `invalid_grant`, and after a failed write of the new tokens. Waiting doesn't change those: every later `refresh_connection()` call for that gym raises `RefreshOnHoldError`.